Sizing database columns is the first job for a backend engineer at a chain of veterinary clinics, whose staff intranet will store every security sign-off and its note. The data comes from the Security posture endpoint of Claude Platform's Compliance API, `GET /v1/compliance/organizations/{organization_id}/security_posture`, where a sign-off is a control's `attestation` object. That object has four fields:

| Field | Content |
| --- | --- |
| `state` | Whether the attestation is in effect |
| `attested_at` | When it was made, in RFC 3339 UTC |
| `comment` | The note saved with it, at most 2,000 characters |
| `attested_by` | The person who attested |

The note column therefore needs room for 2,000 characters and must accept nulls. `comment` is `null` when no comment was saved, and also whenever the top-level `comments_status` is anything other than `available`. Before recording "no note left", the importer should check `comments_status`.